A HIPAA-ready Enterprise plan, zero data retention (ZDR) for Claude Code and customer-managed encryption keys (CMEK) have one thing in common for Security posture in claude.ai: Anthropic stores attestations under each of them. An attestation records how an organization stands on a security control, and it has two stored parts, its fields and its comment (a written answer). None of these three data-handling settings shortens how long the fields or a saved comment are stored. A HIPAA-ready Enterprise plan usually prevents saving comments, but a comment that was saved is still stored.